clinical-note-extract, a skill in Anthropic's anthropics/healthcare repository, includes default plausibility ranges for lung function and lab measures that apply when the schema omits `range`. FEV1 % predicted, FVC % predicted and DLCO % predicted each have bounds of 5 to 150%. eGFR is bounded at 1 to 200 mL/min/1.73m², and HbA1c at 3 to 20%. The skill treats these as sanity bounds, not normal ranges, so an out-of-range value is flagged instead of dropped.